**`config/mcp-proxy.yaml`: reference proxy config for an MCP tunnel**

`config/mcp-proxy.yaml` configures `mcp-proxy`, the proxy in a Claude Enterprise MCP tunnel stack on Docker Compose. It sets the listen address, log level, shutdown timeout, TLS files, routes, and allowed upstream ranges. With `local_tunnel_client: true`, the proxy refuses unknown keys in the file.

```yaml
listen_addr: ":8080"
log_level: info
shutdown_timeout: 30s
# The proxy then refuses unknown keys in this file.
local_tunnel_client: true
tls:
  cert_file: /data/tls.crt
  key_file: /data/tls.key
routes:
  docs: http://docs-mcp.example.corp:8080
  search: http://10.0.12.7:9000
upstream:
  allowed_ips:
    - 10.0.0.0/8
```

Swap `docs` and `search` for your own routes.